**Compile-check questions as a false-positive trigger**

A compile-check question asks a model to confirm that a program builds cleanly. On Claude Fable 5.1, that wording raises the chance of a safeguard false positive, where the safety classifiers block a benign request and return `stop_reason: "refusal"`. The recommended change is to ask about bugs instead.

Avoid:

```text
Does this program compile without errors?
```

Prefer:

```text
Are there any bugs in this program?
```